**Q: Apart from coding tools, what did Sourcegraph actually do with Claude for Work, and what did it get out of it?**

According to Anthropic's Claude Enterprise case study, Sourcegraph, a code intelligence company, used Claude for Work to turn community feedback into actionable insights for its product team. The study names three results. Analysis of community feedback got faster, the product team became more responsive to user needs, and competitor sentiment analysis became simpler. In practice, Sourcegraph used Claude to synthesize and analyze the large amounts of community feedback it collects, through weekly feedback reports for the product team and a dashboard that compares user sentiment across competitors.